**Executors and tool contracts in merchant-mcp-server**

merchant-mcp-server, the MCP server that the hosted merchant agent calls in Anthropic's anthropics/commerce-agents repository, runs its tools through `merchant_agent.executor`. Every connection gets one executor and therefore one provenance record, the record that read tools such as `search_listings` write to. The server lists each tool under the registry's description and input schema. As a result, the agent on Managed Agents sees the same tool contract as the repository's other two paths.